**Q: For per-compaction token reporting from Claude API traces, the `anthropic.compaction` span seems like the obvious source. Correct?**

Look one level lower. For a compaction's model and token usage, read the `anthropic.model_request` spans nested under the `anthropic.compaction` span. In your observability platform, that means locating the `anthropic.compaction` span and then taking the values from the model request spans beneath it.

If you have queries from the Claude API OpenTelemetry beta that took the model or token usage directly from `anthropic.compaction` spans, migrate them to the `anthropic.model_request` spans. When you total tokens, remove duplicate spans by trace ID and span ID first, because a destination can receive the same span more than once.